**Oversized enums in Claude API tool definitions**

An enum is the fixed list of values that a tool parameter accepts. When it grows too large, it becomes a likely cause of Claude passing values that fall outside the list. The other likely cause is that the tool lacks strict mode (`strict: true`). Two fixes are available for out-of-enum values: shrink the enum, or add `input_examples`, sample inputs that show valid choices.